`gen_ai.request.max_tokens`, `anthropic.beta`, and `gen_ai.output.type` describe a Messages API request on its `anthropic.messages.create` OpenTelemetry span, emitted by the Claude API and the Anthropic SDK. `gen_ai.request.max_tokens` is an `int` with the request's `max_tokens`. `anthropic.beta` is a string array of the beta names in the request's `anthropic-beta` header. `gen_ai.output.type` is the string `json` when the request sets the output format to JSON, and it is absent otherwise.